**Q: I built a small MCP server for browser tasks and wanted to call it "Claude Browser" in my Claude Code config. Why won't it register?**

That name is reserved. Claude Code 2.1.205 reserved the MCP server name "Claude Browser" alongside "Claude Preview", and user-configured MCP servers can no longer register under either name. The reservation was made ahead of the rename of a pane in Claude Desktop.

To get your server registered, give it a name in your configuration other than "Claude Browser" or "Claude Preview".